**Q: I keep my notes in the Drafts app on my Mac and saw something called "Drafts" among the plugins in the Claude marketplace. What is it, and how does it reach the app?**

A: That listing is a Model Context Protocol (MCP) server, a piece of software that gives an AI assistant a set of tools it can call. This one connects assistants to the Drafts app on macOS, and AppleScript is the mechanism it uses to interact with the app. Its short description in the plugins section of the Claude marketplace reads "MCP server for interacting with the Drafts app on macOS", and the page carries an "Add to Claude" link. The tools it exposes all begin with `drafts_`, such as `drafts_search` and `drafts_create_draft`.